`/regulatory-legal:cold-start-interview`, the setup interview for the Regulatory Counsel plugin in Anthropic's claude-for-legal repository, asks different escalation questions of firm lawyers and in-house users. Someone at a midsize or large firm is asked about the approval chain, billing thresholds, and who signs off above them. An in-house user is asked about the escalation matrix, who the GC/CLO is, and when something goes to the business.